**Q: I keep hearing about Zoom Rivet, but what does it actually do for an app? Is it an API client, an event thing, or something else?**

It covers several of those roles. The Rivet SDK skill in the partner-built Zoom plugin for Claude (GitHub repository anthropics/knowledge-work-plugins) describes Zoom Rivet as an orchestration layer, an architecture pattern it confirmed by validating Zoom's Rivet repositories. The skill names three parts of that layer. Typed endpoint wrappers handle API operations. Webhook consumer methods handle events. OAuth helper behavior is embedded in the client lifecycle. API calls, event handling and OAuth help therefore all appear in the skill's account of what Rivet provides.